**Which parameters give me Claude token usage oldest day first, ready for a dashboard line chart?**

A time series from the beta Usage and Cost Analytics API needs two settings together: `time_bucket_width` to split the range into buckets, and `order_by=time` to return rows one bucket after another. The newest bucket comes first by default, so add `order=asc` to start with the oldest:

```text
GET /v1/organizations/analytics/usage?starting_at=2026-09-01T00:00:00Z&ending_at=2026-09-08T00:00:00Z&time_bucket_width=1d&order_by=time&order=asc&group_by[]=model
```

A direct HTTP call must also carry the `anthropic-beta: analytics-usage-cost-2026-08-24` and `anthropic-version` headers.

Because this request groups by model, a day can hold several rows. Inside each bucket, the largest rows come first. Without `order_by=time`, bucketed rows are ranked by the metric across the whole range instead.